**Q: Is adding resources to a Claude API session generally available, or do I still need a beta header?**

It's in beta. The Claude API's Add Session Resource endpoint, `POST /v1/sessions/{session_id}/resources`, attaches an uploaded file to a Managed Agents session, and Anthropic's example requests for it carry two version-related headers:

```
anthropic-version: 2026-10-21
anthropic-beta: managed-agents-2026-04-01
```

The `anthropic-beta` value `managed-agents-2026-04-01` names the Managed Agents beta, and `2026-10-21` is the `anthropic-version` sent alongside it. The same pair appears in the examples for api.anthropic.com, for Claude Platform on AWS and for Google Cloud (Anthropic managed), so copy both lines exactly whichever of those three you use.